**In Python, can I assume `m.capabilities` is always populated on a Claude model object, or do I need to be defensive?**

Add a guard. In the Anthropic Python SDK, the `capabilities` field on a model object from the Claude Models API is either a typed object or `None`. Check that it exists first, then follow the attributes down to the capability you need and read `.supported` at the leaf, meaning the last level of that path.

```python
m = client.models.retrieve("claude-opus-4-8")
if caps := m.capabilities:
    caps.image_input.supported               # vision
    caps.thinking.types.adaptive.supported   # adaptive thinking
```

The `:=` assignment binds `caps` and skips the block when `capabilities` is `None`. Inside a comprehension, `m.capabilities and m.capabilities.image_input.supported` gives the same protection.